In Java, the switch to Amazon Bedrock's `bedrock-mantle` endpoint happens on the client builder. A developer starts from `AnthropicOkHttpClient.builder()` in Anthropic's Java SDK and attaches a backend made for Claude in Amazon Bedrock, `BedrockMantleBackend.fromEnv()`. The program below asks Claude Opus 5.5 a question and prints the first text block of the answer.

```java
import com.anthropic.bedrock.backends.BedrockMantleBackend;
import com.anthropic.client.AnthropicClient;
import com.anthropic.client.okhttp.AnthropicOkHttpClient;
import com.anthropic.models.messages.ContentBlock;
import com.anthropic.models.messages.Message;
import com.anthropic.models.messages.MessageCreateParams;

void main() {
    AnthropicClient client = AnthropicOkHttpClient.builder()
        .backend(BedrockMantleBackend.fromEnv())
        .build();

    Message message = client.messages().create(
        MessageCreateParams.builder()
            .model("anthropic.claude-opus-5-5")
            .maxTokens(1024)
            .addUserMessage("Name three sorting algorithms.")
            .build()
    );

    message.content().stream()
        .filter(ContentBlock::isText)
        .findFirst()
        .ifPresent(block -> IO.println(block.asText().text()));
}
```